**Model-based grading in the "Building evals" recipe**

Model-based grading is an evaluation technique shown in the Claude Cookbook recipe "Building evals", published March 3, 2024. An eval is a set of test prompts whose model outputs receive a score. In this method, Claude reads each output and assigns the grade that a human reviewer would otherwise assign. The recipe introduces it because manual grading must be repeated on every run of the eval, which quickly becomes tedious once the eval reaches a realistic size of dozens, hundreds or even thousands of questions.